`SandboxManager.spawnSandboxed()` starts commands under the experimental MXC backend of the Anthropic Sandbox Runtime (srt) on Windows. The MXC SDK starts the process itself, so this method is used rather than `wrapWithSandboxArgv()`, which throws under this backend. Calling `kill()` ends the command and everything it started. The pattern pipes the output streams, waits for the result and then disposes of the process:

```typescript
const proc = await SandboxManager.spawnSandboxed('npm test', { cwd })
proc.stdout?.pipe(process.stdout)
proc.stderr?.pipe(process.stderr)
const { exitCode, timedOut } = await proc.wait()
proc.dispose()
```